An aquarium-supplies shop keeps an old laptop awake under the counter so that a timer script can wake an agent every hour to look at stock levels. When the laptop sleeps, the check silently stops.

Claude Managed Agents has scheduled deployments for this kind of recurring work. A scheduled deployment runs an agent on a cron schedule, and each firing creates its own session autonomously, so no outside timer has to start anything. The feature suits a predictable cadence, such as hourly monitors, nightly triage or weekly compliance scans.

The shop's developer creates one deployment with the agent, an environment, a starting event and this schedule:

```json
"schedule": {
  "type": "cron",
  "expression": "0 * * * *",
  "timezone": "America/New_York"
}
```

Scheduled deployments require the `managed-agents-2026-04-01` beta header. Execution is jittered to spread load, so an hourly deployment can fire up to 9 minutes late.